**Q: I see several markdown files in the clinical-trial-protocol-skill's waypoints folder. Going by the 02 prefix, `02_protocol_draft.md` is just the Step 2 output, isn't it?**

No. Despite its prefix, `02_protocol_draft.md` is the complete protocol, and Anthropic's clinical-trial-protocol-skill concatenates it in Step 4. The Step 2 output is a different file, `02_protocol_foundation.md`. The skill saves its protocol text in the `waypoints/` directory, its store of working files, as follows:

```
02_protocol_foundation.md      # Protocol sections 1-6 (Step 2)
03_protocol_intervention.md    # Protocol sections 7-8 (Step 3)
04_protocol_operations.md      # Protocol sections 9-12 (Step 4)
02_protocol_draft.md           # Complete protocol (concatenated in Step 4)
```

Steps 2, 3 and 4 each write their own group of sections to a separate file, while the draft file holds the whole protocol in one place.